**Which permissions a Claude Desktop configuration key needs**

Fetching the Claude Desktop configuration through the Admin API and overwriting it are granted separately. A job that only downloads the document needs the scope `read:desktop_config`, while a job that replaces it needs `write:desktop_config`. A pipeline that reads the current document and then writes an edited one uses both. If the Primary Owner can't find these scopes when creating a key, the thing to check is whether they have switched to the Claude Desktop deployment's organization.